A bike-share operator is opening new docking stations, and management has approved a single paragraph announcing it. The campaign coordinator now needs that news on the website, in a member email, on social media, inside the app and in a note for the sales team, all saying the same thing.

For this he can use brand-voice-channel-adaptation, a skill in the Brand Tone Skills - Automations.app plugin from the Claude marketplace. It adapts one approved message into consistent website, email, social, in-app and sales variants. Each variant gets a structure and tone appropriate to its channel, while the set stays consistent. The skill is meant for coordinated campaigns or editorial rollout, and a launch across five channels is such a campaign. His input to brand-voice-channel-adaptation is the approved paragraph, since the skill works from one message that has already been agreed.